`anthropic-efs-transcripts-removal` is the source identity, or session job label, that unlocks transcript deletion on the transcripts role of a customer-held Amazon S3 bucket in Claude Platform's Enterprise Frontier Safeguards (EFS). A session carrying it may call `s3:ListBucketVersions` and `s3:DeleteObjectVersion` (permanent deletion) under `transcripts/*`. The CloudFormation template denies that identity to every caller except Anthropic's role `anthropic-storage-broker-transcripts`:

```yaml
- Sid: OnlyNamedRolesMayRemove
  Effect: Deny
  Principal: {"AWS": "*"}
  Action: sts:AssumeRole
  Condition:
    ArnNotEquals:
      aws:PrincipalArn: ["arn:aws:iam::804820989669:role/anthropic-storage-broker-transcripts"]
    StringEquals:
      sts:SourceIdentity: anthropic-efs-transcripts-removal
```